**Which Pathmode tools deal with intents?**

The Pathmode plugin in the Claude marketplace connects AI agents to a product team's Intent Layer, and eleven of the tools it lists carry the word intent in their names:

```
get_current_intent
list_intents
get_intent
get_intent_relations
search_intents
analyze_intent_graph
create_intent
update_intent
update_intent_status
intent_save
intent_export
```

Nine of these names begin with a verb: get, list, search, analyze, create or update. The other two, `intent_save` and `intent_export`, put the word intent first. Note that `update_intent` and `update_intent_status` are listed as separate tools, as are `get_intent` and `get_current_intent`.